Setting a Model Context Protocol (MCP) proposal's status to `Draft` falls to its sponsor, the Core Maintainer or Maintainer championing it, who makes that update and self-assigns after agreeing to take the SEP on. The author's part comes earlier: tagging potential sponsors drawn from the Maintainers list in MAINTAINERS.md, and then waiting for one to accept. SEP-1850, the PR-Based SEP Workflow accepted on 2025-11-28, lays out this sponsorship request.